`propose_skills` is a Claude Code tool that shows you a card of proposed skills. Skills are reusable prompt-based workflows for Claude. You review the proposals on the card and can save them to your claude.ai account. The tool is available in some Projects and cloud Cowork sessions, not in every session.